**Q: Our monitoring asserts `usage.output_tokens <= max_tokens` and it fired last night on a single Claude API call. Did the limit break?**

Check whether that request used server tools, because the assertion doesn't hold for them. A request with server tools can call the model more than once, so the `usage.output_tokens` reported for that one request can be higher than `max_tokens`. Nothing has malfunctioned when that happens.

`max_tokens` is still the hard limit on output: it covers thinking and text together, and Claude doesn't write past it. The mismatch comes from several model calls sitting behind one request. Exempt server-tool requests from the alert, or have it expect totals above `max_tokens` for them.